**Worked example: sorting telemetry tasks after the December 16, 2026 change**

An admin at an organization with an API account reads an entry in Anthropic's Claude changelog dated December 16, 2026, listed under "IT and admins" as the department and "API" as the account type. It announces that Console API keys can now only view and test telemetry destinations. The admin has four tasks to sort.

*Task one is to view the existing telemetry destinations.* A Console API key still does this.

*Task two is to test one of them.* Testing also remains available to the key.

*Task three is to add a new destination from the command line.* Adding no longer works with a Console API key. The admin signs in to the ant CLI, the `ant` command-line tool, as an admin:

```
ant auth login --admin --profile otel-setup
```

With that admin sign-in, adding, changing and deleting destinations are all possible.

*Task four is to delete an old destination using a token.* The admin first considers an Admin API key, but the changelog puts Admin API keys under the same limit as other API keys. The credential that works is a service account's `org:admin` token, which can add, change or delete a telemetry destination.

The result is that two of the four tasks stay on the Console API key, while the addition and the deletion move to admin credentials. Either of those two could also have been done through the OpenTelemetry settings in the Console.